Bucket retirement for customer-owned storage on Google Cloud, in the Enterprise Frontier Safeguards (EFS) beta, follows a fixed sequence, and taking steps out of order can lose data:

1. Respond to every workspace's open Safety Cases and wait for them to close.
2. Take each workspace off the bucket.
3. Send test requests with no sensitive data until no new objects arrive.
4. Stop any pipeline from applying the Terraform setup file.
5. Talk to your Anthropic account team and wait for confirmation that Anthropic has stopped using the bucket.
6. Remove Anthropic's grants and nothing else.